The inner `catch` around stream reading in the Claude Managed Agents (beta) TypeScript reference custom tool loop reconnects on every error, since some runtimes raise their own error when an open stream times out. The outer `catch`, covering stream opening, session retrieval and history listing, is stricter:

```typescript
} catch (error) {
  if (!(error instanceof Anthropic.APIError)) throw error;
  const status = error.status ?? 500;
  if (status < 500 && ![408, 409, 429].includes(status)) throw error;
  console.log(`Connecting failed, retrying: ${error}`);
} finally {
  stream?.controller.abort();
}
await sleep(1000);
```

Only 408, 409, 429, 5xx or a missing status earn another attempt.